# Spot the bug: four fragments from async tools loops

Each fragment is from a Python agent that uses async tools on the Claude Messages API, where a slow call gets a `"status": "running"` result first and its final result later. `running` maps `tool_use` ids to futures.

**Fragment 1**

```python
messages.append({"role": "assistant", "content": response.content})
futures.wait(running.values(), timeout=limit, return_when=futures.FIRST_COMPLETED)
```

The response is stored too soon. If an error strikes while the `wait` call is held, `messages` contains a call with no answer. Hold or collect first, start new calls second, then append the response and one `user` message of results.

**Fragment 2**

```python
results = [handle(call) for call in calls if call.name != "wait"]
```

One raising tool ends the loop, taking Claude's response and any collected late results with it. Catch per call, and answer that id with `"content": f"{type(error).__name__}: {error}"` and `"status": "failed"`.

**Fragment 3**

```python
if response.content:
    messages.append({"role": "assistant", "content": response.content})
messages.append({"role": "user", "content": results})
```

Skipping an empty response is correct, but the results then belong in the existing last `user` message. Pop it and rebuild it, letting a call's newer result replace its older one. Replacement suits a final result that follows a first running result; progress updates need different rules.

**Fragment 4**

```python
finally:
    executor.shutdown(wait=False, cancel_futures=True)
```

The shutdown call is right, but steps are missing before it. Gather real results for calls that just finished, write a `failed` result saying the outcome is unknown for each call still running, and set the stop event. Add those results to `messages`. No request is sent; they matter when the saved conversation is sent again. Each slow tool also needs a time limit and must stop on the event, child processes included.